"Claude provided this file at the request of a user and may have created or modified the file contents." That action description appears in the metadata of supported media files that Claude produces with the code execution tool and that you download via the Files API on the Claude API. Alongside it are a timestamp and the issuer, which is Anthropic. Details of you, your organization, and your request are absent. These items make up a cryptographically signed, embedded manifest known as the C2PA Content Credential.